**"A conversation with Dario Amodei & Daniela Amodei" (Code w/ Claude 2026)**

"A conversation with Dario Amodei & Daniela Amodei" is a session from Code w/ Claude 2026 San Francisco, an event whose program included keynotes, demos and conversations with the teams behind Claude. Ami Vora moderated the discussion between the two named speakers. The session was recorded, and its page on claude.com offers a "Watch recording" option so that it can be replayed.